A chess-commentary site was written for an earlier Claude model, and each request hands the model a fixed allowance of reasoning tokens. The developer changes the model ID to `claude-opus-5-6` and finds that the setting is no longer accepted.

The old code uses extended thinking, the manual mode that sets `thinking.type` to "enabled" together with `budget_tokens`. That mode belongs to earlier models. It is deprecated on Claude Opus 4.6 and Claude Sonnet 4.6, and later models do not accept it. Claude Opus 5.6 is one of those later models.

The fix is to remove the manual mode and its `budget_tokens` value from the request. Claude Opus 5.6 uses adaptive thinking, always on, in which the model decides how much to think. The developer influences the depth of the chess analysis through the effort parameter, whose default on this model is `medium`.